**Can I check a dream's token usage in the Claude API beta? I believe fetching it by ID shows that.**

It does. A dream is an asynchronous job that uses past sessions to produce a reorganized version of a memory store. Get a Dream fetches one by ID so that you can check three things: its status, its output memory store and its token usage.

For an overview instead of one job, List Dreams returns the dreams in the workspace, ordered newest first.

```
GET /v1/dreams/{dream_id}    Get a Dream
GET /v1/dreams               List Dreams
```